`aws-external-anthropic:UpdateSkill` is the IAM action that controls changes to a skill's versions on Claude Platform on AWS. It authorizes adding a version with `POST /v1/skills/{id}/versions` and removing one with `DELETE /v1/skills/{id}/versions/{version}`. Neither `CreateSkill` nor `DeleteSkill` covers these routes; those two apply to the skill itself, at `POST /v1/skills` and `DELETE /v1/skills/{id}`.